A conference organizer is putting together a panel on AI tools in research software and wants to describe a speaker's ties to Anthropic accurately in the program. Her candidate is Brendan MacLean, principal developer of Skyline, the open source protein analysis software maintained at the University of Washington's MacCoss Lab. Two connections apply. MacLean himself is a Claude Developer Ambassador. His lab, the MacCoss Lab, is part of Anthropic's Claude for Open Source program. Anthropic states both in its article "Onboarding Claude Code like a new developer: Lessons from 17 years of development," which recounts how the method MacLean uses to bring new developers into a 700,000-line codebase also worked on Claude Code.